**Log Level per Request (MCP Inspector Logs tab)**

**Log Level per Request** is the control that the MCP Inspector's **Logs** tab shows on a modern connection, one using MCP's 2026-07-28 revision. Picking a level stamps it on every subsequent request as `_meta["io.modelcontextprotocol/logLevel"]`, and the stamp is visible in the Network tab's request body. Choosing **Off** omits the `logLevel` key entirely, so the same tool call produces no logs. That silence is correct behavior. The test server config `test-servers/configs/logging-modern-http.json` reproduces it.